A DevOps engineer at an architecture firm sees his certificate check for an MCP tunnel fail with HTTP 403. His log records only the status number, so he cannot tell one refusal from another.

The check calls List Tunnel Certificates (`GET /v1/organizations/tunnels/{tunnel_id}/certificates`), a deprecated beta endpoint of the Admin API. It has one specific error code, `sandbox_egress_restricted`, which comes with status 403. The code appears in the response body as the value of `error.details.error_code`. Like any method, the endpoint can also return the general HTTP errors, so the status alone does not prove which case occurred.

He should log the body and test whether `error.details.error_code` equals `sandbox_egress_restricted`, while keeping a fallback branch for general errors. The endpoint will be removed after a migration window, and `/v1/tunnels` on the Claude API supersedes it.